Which beta messages can carry `clearAt` or `outputConfig` in PHP under API version `2026-10-21` of the Claude API? System messages can, and the other two roles cannot. Handing either value to `BetaMessageParam::with()` together with the user or assistant role leaves it out of the resulting object. Both properties exist only on `BetaSystemMessageParam`. References to the old enum `BetaMessageParam\ClearAt` need updating as well, since its name is now `BetaSystemMessageParam\ClearAt`.